**Uploads work now, but the sandbox can't see the files (self-hosted Claude Managed Agents on Kubernetes)**

*At first I couldn't upload anything. Our admin changed a server setting and uploads succeed, yet the agent's sandbox has nothing. What's missing?*

Your admin fixed the first step: the Files API is off after you install a self-hosted server, and files can't be uploaded until it's set up. On Kubernetes there is a second step, because sandboxes get files only after you also turn on copying.

Two limits remain even with the Files API set up. Workers that you start yourself don't get files, so check how your workers are launched. Clients also can't download uploads, which rules out fetching a file back as a way to verify it.